**Launch forms of the MCP Inspector web client**

The MCP Inspector web client, the browser interface for inspecting Model Context Protocol servers, accepts several launch forms. With no arguments, servers are added through the UI. With a command after the package name, it starts with an ad-hoc stdio server. With `--catalog`, it takes its server list from a catalog file.

```bash
npx @modelcontextprotocol/inspector                       # empty, add servers in the UI
npx @modelcontextprotocol/inspector node build/index.js   # with an ad-hoc stdio server
npx @modelcontextprotocol/inspector --catalog ./mcp.json  # with a catalog file
```